Setup of a plant does not stop when someone cannot supply a rate, a piece of machining data or a time setting. Claude writes a marked placeholder, states the assumption behind it, lists it among the gaps and continues. The placeholder has limits for clocks: no skill treats a placeholder source clock as verified, and one asked to correlate across it declines and reports the alignment gap instead. This handling of unknown answers is set by the `onboarding` skill in Anthropic's Claude for Manufacturing plugin.